A paralegal fears an answer that quotes a payment term from the original agreement when a later amendment replaced it. Would a bigger model fix that? The README of the contracts skill in Anthropic's Claude for Healthcare plugin concludes that "chain resolution is architecture, not model". Grouping a contract family into one extraction call lifted every tested model (opus, fable, sonnet and haiku) to a chain-resolution rate of about 87–93%, with a stale-term trap rate of 0–8%. Reading each document separately resolved only 53–64% of chains and asserted a displaced base term in 80–98% of the families that had one. Both results were measured. The skill's `sweep.mjs` runs extraction per amendment family via `--groups`, so supersession is resolved where the chain is visible.